**Are Managed Agents vaults only for MCP auth? My agent also calls a plain REST API that needs a key.**

Vaults cover more than MCP. In Claude Managed Agents (beta), a vault holds credentials that Anthropic manages on your behalf, and alongside MCP credentials it supports a kind called `environment_variable`. These credentials are substituted into outbound requests at egress, meaning at the point where the request goes out.

That makes `environment_variable` the kind to look at for your REST API key, while OAuth credentials and static bearer tokens are the MCP kinds. As with any secret in a vault, you add it with `POST /v1/vaults/{vault_id}/credentials`, and you attach the vault to the session with `vault_ids`.